**`--source` symlinks and the deny rule**

The `--source` option of the Code Modernization plugin makes `legacy/<name>` a symlink. The recommended deny rule `Edit(/legacy/**)` matches the link's path and not the path of its target. Whenever `legacy/<name>` is a symlink, the user should therefore add two settings. The first allows reading the target:

```json
"additionalDirectories": ["/path/to/code"]
```

The second is a deny rule for the real path:

```json
"Edit(//path/to/code/**)"
```